`IZoomVideoSDKDelegate` is the C++ callback interface of the Zoom Video SDK for Windows, the class through which SDK events reach an application. Every method in it is declared pure virtual, in the form `virtual void ... = 0`. An implementation is registered by passing it to `addListener` on `IZoomVideoSDK`, the SDK's main interface. This description follows the Windows API reference in the partner-built Zoom plugin of Anthropic's knowledge-work-plugins repository.

```cpp
class IZoomVideoSDK {
public:
    virtual void addListener(IZoomVideoSDKDelegate* listener) = 0;
};

class IZoomVideoSDKDelegate {
public:
    virtual void onSessionJoin() = 0;
    // further callbacks, all pure virtual
};
```